**Q: I listed `/*` under Allowed API paths for our Claude Tag authorization server connection so everything would pass. Claude's call to `/graphql` still gets a 403. Is the wildcard broken?**

It isn't a wildcard in that field. In **Allowed API paths** on an authorization server connection in Claude Tag's federated agent access, `*` matches only a literal `*` character, so a listed path of `/*` doesn't cover `/graphql`. Capitalization has to match as well. A request whose path isn't under any listed path gets HTTP 403 with the reason "request blocked: this credential lists allowed API paths, and this path is not under one of them or could not be read safely". For Claude to reach `/graphql`, change the allowed API paths so a listed path covers it.